**Creating, controlling and removing a Zoom Video SDK session**

Creating a Zoom Video SDK session takes `POST /videosdk/sessions` (`Createasession`), and a GET on that path lists sessions. In-session event controls go through `PATCH /videosdk/sessions/{sessionId}/events` (`inSessionEventsControl`), while a status update uses a different method, `PUT /videosdk/sessions/{sessionId}/status` (`sessionStatus`). GET and DELETE on `/videosdk/sessions/{sessionId}` read and delete the session. All of these belong to the Sessions tag in the partner-built Zoom plugin's reference.